The only employment lawyer at a restaurant group gets four requests before lunch: an overtime question, an offer letter with a non-compete, a planned firing, and a manager who wants to bring someone on as a contractor.

The employment-legal plugin in Anthropic's Claude for Legal has a command for each. It starts with `/employment-legal:cold-start-interview`, which learns her jurisdictions and escalation rules. After that, `/employment-legal:wage-hour-qa` gives jurisdiction-aware wage/hour and employment Q&A for the overtime question. `/employment-legal:hiring-review` reviews the offer letter and its restrictive covenants. `/employment-legal:termination-review` reviews the firing with high-risk flag detection. `/employment-legal:worker-classification` classifies the proposed engagement against the state test.

A risk flag from these skills aids her own analysis. It is not Anthropic's view of the law, and she remains responsible for the positions taken.